An engineer on an online shop's support agent, built on Claude Fable 5.1, knows that something in the conversation shifts between requests but cannot find where. Fable 5.1 has preserved thinking, so an edit to already-sent content loses the reasoning after it or fails the request.

Running the migration script `prefix_diff.py` on captured request bodies locates the edit. With each mismatch it prints an attribution line naming the site and, for changed text, the first character that differs:

```text
system[0] changed at char 53: "... Be concise." -> "... Be concise. Current time: 2026-09-02T15:04:05Z."
tools: lookup_order description changed at char 23: "...order by id." -> "...order by id. Today is 2026-09-02."
messages[2] (user) content[1] (text) removed: {"text":"<reminder>Answer in one sentenc...
messages[1..2] removed (assistant, user)
```

These four lines show a timestamp in the system prompt, a date appended to a tool description, a stripped reminder block, and two dropped messages.